**I had our cluster and two servers set up as SSH hosts in the Claude Science desktop app. I assume they carry over when I move to Claude?**

No, you need to connect each server or cluster again in Claude. There are two ways to do it. The recommended one is remote control. The other is connecting over SSH from the Claude desktop app, using your existing key.

The two differ in sandboxing, so weigh that before choosing. With remote control, code runs in a sandbox by default. Over SSH, shell commands run without a sandbox. Whichever you pick, repeat the connection for the cluster and for both servers, since each host from the closed Claude Science desktop app is reconnected individually.